An internal-tools engineer ships an agent that loads the company's extension folders at startup. Now and then a colleague reports that a command is missing, and it turns out a folder path was mistyped. So far the engineer has only found out by comparing what loaded against what should have.

The Claude Agent SDK for TypeScript reports this directly. Version 0.3.283 added `plugin_errors` to the `SDKSystemMessage` type, the `system/init` message that a session emits. Its entries include `path` for a `--plugin-dir` entry that did not load, which identifies the folder at fault.

With SDK 0.3.283 or later, her host application can read `plugin_errors` when the `system/init` message arrives and show the failing `path` to the user. Because the field is part of the `SDKSystemMessage` type, her TypeScript code can access it as a typed property.